In a pull request at a property-management firm, someone bumps the chart version on the Argo CD app that lets Claude read maintenance tickets. It looks like a one-line upgrade. A reviewer notices that the tunnel's page in claude.ai carries the banner "This is a beta tunnel" and blocks the merge.

The reviewer is right. In Claude Enterprise, an MCP tunnel with that banner runs Helm chart 2 (or earlier) or the research preview's Docker Compose file, and it can't be upgraded in place. The old install's chart must never be changed, because with Argo CD or `helm template` nothing prevents chart 3 from replacing that install. The correct route is to build a separate new tunnel beside it, move members over, and keep the old tunnel working until the replacement is complete.